# Triage script for Claude Tag requests at an IT help desk

Use these prompts when someone asks for a change to Claude's behavior in Slack. Such changes are Claude Tag settings, and the Claude Tag API that edits them is a beta (header `experimental-claude-tag-2026-10-21`) offered only to Claude Enterprise organizations.

**"What are you trying to achieve?"** Four goals justify adjusting the settings:

1. Claude should be on, or off, in a particular channel.
2. All channels in a workspace should get the same behavior.
3. Each channel needs approval before Claude answers in it.
4. The Slack configuration lives in a repository.

**"Does your organization already use Terraform?"** A yes ends the API conversation. Route the request to managing Claude Tag with Terraform.

**"Should this channel simply match the rest?"** Channels inherit by default from their workspace and from the organization's Slack defaults. An organization owner maintains those defaults in claude.ai. When the channel is supposed to follow them, leave the setting untouched.

**"Do we have the channel's Claude Tag ID?"** Updates are addressed to an ID that starts with `slch_`. Listing channels filtered by Slack's workspace and channel IDs returns it. An empty result has two follow-ups. Organizations on a Slack Enterprise Grid look under the Grid's ID before anything else. If that doesn't apply or finds nothing, set up the channel so that it receives an `slch_` ID.

**"The API rejected one setting. Did the others save?"** They did not. A rejection of a single setting, on either a channel or a workspace, leaves every setting in that request unstored. Correct the rejected setting and send the full set of intended changes again.